Project tags on Claude Enterprise plans (beta) label projects with cost codes, and each task has its own role requirement. Creating tags and managing their values takes Primary Owner, Owner, or a custom role with Owner access. Setting the tags on a project takes "Can edit" access to that project. Viewing spend by tag takes Primary Owner, Owner, or a custom role with both Analytics view and Billing view access. Creating API keys is limited to the Primary Owner.